**Q: Our log scrubber for the Claude Code self-hosted runner matches `oat01-` to find the OAuth token. That covers every token, doesn't it?**

Not anymore. Claude Code 2.1.332 (November 25, 2026) changed the self-hosted runner's `CLAUDE_CODE_OAUTH_TOKEN` so that its prefix can end in `oat02-` as well as `oat01-`. A rule that looks only for `oat01-` will miss a token with the newer prefix. Update every log scrubber and proxy rule that matches `oat01-` so that it handles both forms. Make sure, too, that the masking covers the whole value of the token.